`core.fsmonitor` is empty for git inside the `checkout` and `post-session` lifecycle hooks of a Claude Code self-hosted runner, starting with v2.1.280, so git doesn't run a monitor program that a configuration file names. The four signing-program keys are handled in a similar way: `gpg.program`, `gpg.openpgp.program`, `gpg.x509.program` and `gpg.ssh.program` hold paths that the runner sets, and a configuration file never supplies them. Self-hosted environments are in public beta on Team and Enterprise plans.